Claude organization data exports on Team and Enterprise plans list artifacts as links but leave out their contents. An export doesn't include artifacts' text, files, saved data, comments, or earlier versions, and files uploaded to artifacts are excluded as well. Saved data is in transition: Anthropic is removing artifacts' saved data from exports, and until that change reaches an organization, its export may still include it.